**The 8 KB limit on security guidance in Claude Code**

A developer who keeps `~/.claude/claude-security-guidance.md` for every project, while the team commits `.claude/claude-security-guidance.md` to the repository, ends up with both sets of rules in effect. Adding `.claude/claude-security-guidance.local.md` brings in a third. All three texts share one 8 KB allowance, because Claude Code's security-guidance plugin reads every rule file location that exists and joins the contents together before its security reviews use them.